# How to run a dream from the Console in Claude Managed Agents

"Agents that remember — Memory stores and Dreaming" is a Code with Claude 2026 workshop in the anthropics/cwc-workshops repository. It describes Dreaming as a batch job that reads an existing memory store and past session transcripts and writes distilled memories into a new memory store. The workshop's setup requires an organization that has been added to the research preview. These are its Console steps.

1. Go to `https://platform.claude.com/workspaces/<workspace>/dreams` and press **Dream**.
2. Paste in the session IDs as a comma-separated list. `HIST1` to `HIST3` hold the three historical sessions seeded by the workshop's bootstrap script, and `SES_C` and `SES_D` hold two sessions created earlier in the CLI with the memory store attached:

   ```bash
   echo "$HIST1,$HIST2,$HIST3,$SES_C,$SES_D"
   ```

   If you created your other sessions in the Console, print only the historical IDs:

   ```bash
   echo "$HIST1,$HIST2,$HIST3"
   ```
3. Toggle **Use custom instructions** and enter a steering prompt. The workshop's example is "I am attending CwC, and I want to remember what I've learned."
4. Watch live progress on the same Dreams page.
5. Inspect the result. The link in the dream detail shows the changes that the dream made, as a snapshotted comparison. The **Memory Stores** page lets you compare different output stores against one another, as a live comparison.
6. Optionally retire the old store. Open **Memory Stores**, click the three dots on the relevant store and choose Archive. The workshop places this step last, after a new session has been created on the dream's output store.